**If we pipe Cowork activity into our SIEM, can that double as our compliance audit log?**

You can stream the activity, but don't treat it as your audit log. Owners on Team and Enterprise plans can send Claude Cowork events to SIEM (security information and event management) and observability tools using OpenTelemetry. Your security team then sees tool calls, file access, human approval decisions, and more. For compliance purposes, though, OpenTelemetry streaming is not a substitute for audit logging, so plan to use it for security visibility and keep audit logging in place.